# Changes on Claude Fable 5.2 that raise no error

Error dashboards catch rejected requests. Several differences on Claude Fable 5.2 (`claude-fable-5-2`) pass through the Messages API without a rejection, so they have to be looked for on purpose.

The first is effort, the setting that controls how deeply the model thinks. A request written for Claude Opus 5.5 without `effort` ran at that model's default, `medium`. The same request on Claude Fable 5.2 runs at `high`, one level up. It succeeds, and only cost, latency and results differ. The remedy is an explicit `effort`, a new effort sweep on your own evals, and fresh cost and latency baselines.

The second concerns `thinking` blocks, which carry the model's reasoning between turns. A router switch, a client-side retry or a fallback after a classifier refusal can hand a Claude Fable 5.2 conversation to another model. The API removes whichever blocks that model can't read, completes the request, and doesn't bill the removed input tokens. Claude Opus 5.5 is such a model: turns after a move to it run without Claude Fable 5.2's thinking blocks. To see the removals, send the `thinking-binding-controls-2026-08-01` beta header. `input_transformations` then has an entry with `reason: "model_binding_mismatch"` for each dropped block.

The third involves accounts. Claude Fable 5.2 thinking blocks produced by a different account are dropped by the API. A stored conversation keeps its reasoning when it is replayed through the account that produced it or through an account linked to that one.

Refusal handling deserves the same check. Code that branches only on the `stop_details.category` values it saw from Claude Opus 5.5 is incomplete, and it should handle every category. An explicit `fallbacks` list (the parameter is in beta) should name only Claude Fable 5.2's permitted fallback targets.